**The `type` property of a `remotes` entry**

`type` sets the transport of a remote Model Context Protocol server in the `server.json` published to the MCP Registry (in preview). It sits in each `remotes` entry and takes `"streamable-http"` or `"sse"`. Remote servers should use Streamable HTTP. The SSE transport is deprecated, so an `"sse"` remote should be published only to support existing clients.

```json
{"type": "streamable-http", "url": "https://analytics.example.com/mcp"}
```